**An admission policy blocks my Secret patches in the owner-reference step of the self-hosted Claude Managed Agents move to Agent Sandbox `v1beta1`. Now what?**

Leave Secrets out of that step 6 loop by dropping `secrets,` from the resource list:

```bash
for object in $(kubectl -n cma get pvc,pods,services -o jsonpath='{range .items[?(@.metadata.ownerReferences[0].apiVersion=="agents.x-k8s.io/v1alpha1")]}{.kind}/{.metadata.name} {end}'); do
  kubectl -n cma patch "$object" --type=json -p '[{"op":"replace","path":"/metadata/ownerReferences/0/apiVersion","value":"agents.x-k8s.io/v1beta1"}]'
done
```

This leaves you a follow-up task. Each time a sandbox that predates the move is deleted, also delete the Secrets whose names begin with `<sandbox-name>-nonce`. If they remain, that session can't get a new sandbox.